Logging an upload usually means recording three things: how to refer to the file later, how big it is and when it will expire. With the Claude Files API in TypeScript (SDK 0.119.0 or later), the upload result supplies all three without another request.

```typescript
const uploaded = await client.files.upload({
  file: await toFile(fs.createReadStream("report.pdf"), undefined, {
    type: "application/pdf",
  }),
});
console.log(uploaded.id, uploaded.size_bytes, uploaded.expires_at);
```

The reference to pass as `file_id` is `uploaded.id`, the byte count is `uploaded.size_bytes`, and the expiry time is `expires_at`.